**What customers can get back from Claude**

Catalog listings and answers about a customer's own bookings are results confined to what the product permits, so output of that kind counts as limited. Code, essays, or a video of any scene show that customers can obtain nearly anything from Claude, and that counts as open-ended. Claude Platform uses the contrast as the output half of classifying an offering as promptable (instructions and output both open-ended) or non-promptable (at least one limited, with the product enforcing it).